# How to prepare for a version change when agents use workload authorization grants

Self-hosted Claude Managed Agents offers workload authorization grants (WAG), a beta feature. Your server signs a short-lived JSON Web Token that identifies an agent, then trades it for an OAuth access token at the authorization server protecting an MCP server. A `wag` credential in a vault connects sessions to that MCP server. The preparation differs by direction.

## Moving to a newer release

1. Open the `CHANGELOG.md` of the release you are about to install and look for changes to grants.
2. Pass what you find to the administrator of each authorization server.

Do both before the upgrade begins.

## Going back to an older release

1. Pick a caller that can read every vault. An `admin` qualifies.
2. With that caller, save the API's record of each active `wag` credential before you roll back.
3. Get the full rollback steps from the documentation in the archive of the release that you are leaving, not the one you are returning to.
4. During the rollback, leave every credential that you recorded in place, along with its vault. This holds even when an error message tells you to delete the credential.

## What a restore can do to credentials

A restore can remove a `wag` credential. When that happens, sessions still call the credential's MCP server, but they use another credential or none at all. The records from step 2 give you something to compare against afterward, so you can see which credentials are gone or different. Deleting or archiving a `wag` credential or its vault by hand has the same effect on running sessions: their calls go out with another credential or none.